Server-to-Server OAuth is Zoom's method for server-side automation without user interaction. According to the authentication reference of the Zoom plugin in Anthropic's knowledge-work-plugins repository, its access token comes from this request:

```bash
curl -X POST "https://zoom.us/oauth/token?grant_type=account_credentials&account_id={accountId}" \
  -H "Authorization: Basic {base64(clientId:clientSecret)}"
```

The grant type is `account_credentials`, and both it and `account_id` are passed in the URL's query string. The Basic header holds the base64 encoding of `clientId:clientSecret`.